Marta runs communications for a small housing nonprofit and writes everything herself: newsletters, blog posts, donor stories. She already uses Claude and wonders whether there is a ready-made set of writing helpers that she could add in one go instead of describing each job from scratch.

The Claude marketplace on claude.com lists a plugin called Content Writer Skills - Automations.app. It bundles 16 practical content writing Agent Skills, each aimed at a particular kind of writing or editing job, such as building a brief, revising a draft or checking facts. Because the skills come together as one plugin, Marta does not have to gather them separately. To get it, she opens the plugin's listing at claude.com/marketplace/plugins/content-writer-skills-automations-app and selects "Add to Claude", which opens in a new tab.